**Blast Radius: a Claude Code mod that pauses before a risky command**

A mod, in Claude Code, is a plugin with a hooks module that can change what Claude Code does and draw its own interface. Blast Radius is one such mod. It lives in the folder `claude-code/mods/blast-radius` of the anthropics/claude-code-playground repository on GitHub, and it is shared as a small, complete example of a mod that pauses a tool call and asks the user to decide. Its job is to hold a risky shell command and show what that command would change before it runs.

The sequence begins when Claude calls Bash with a command that the mod treats as risky. Blast Radius stops the call, works out what the command would touch, and opens a pane with two buttons. Proceed runs the command. Cancel refuses it, and Claude sees both the refusal and the reason. All other commands run as normal.

Three patterns for mod authors are on display:

1. A `tool.call` is held until the user answers, and a refusal is returned as `{ deny }` with a reason that Claude can act on.
2. One report is drawn in either of two places: a `Pane`, or the `AbovePrompt` band when the terminal is too narrow for a pane.
3. Measurement goes through `$.process.run`, with paths passed as arguments so that nothing in them runs as shell.

Blast Radius was built with Claude in Claude Code, and it began as one of ten mod ideas that Claude wrote. Its test runs and screenshots used Claude Sonnet 5. The mod itself does not call a model.